A result's **Details** in a shared Claude Science chat can show teammates in your Team or Enterprise organization the names of that result's data files and the code Claude ran in the chat. Any keys or passwords typed into that code are included. Attached files are exposed as well and should be treated as shared, because a teammate who continues the chat keeps a copy of its messages and files.